**Q: I was told Claude Tag reuses a token for about five minutes, but my gateway logs several different `jti` values from one session inside that window. Is the reuse broken?**

No, both observations fit together. With federated agent access, Claude reuses a token for a session's requests to the same gateway for about five minutes, or until the gateway answers 401 to it. That doesn't limit a session to a single token. A busy session can use many tokens at the same time, so your gateway sees new token IDs (the `jti` claim) during those minutes, mixed in with IDs that repeat.